To stop a Claude Code skill outright instead of skipping a single load-time shell command, a hook can abort the invocation. Claude Code waits for the hooks' answers before it runs the first injected command, so an abort leaves all of them unrun, and the invocation ends in `Operation stopped by hook: <stopReason>`. A `"deny"` decision, by contrast, still lets the skill load. The abort is the response `continue: false` on the `PreSkillShellCommand` event, which requires v2.1.332 or later:

```json
{ "continue": false, "stopReason": "Blocked before loading" }
```